**Q: I'm building retrieval augmented generation on top of Claude. How accurate did the best pipeline in Anthropic's RAG cookbook actually get?**

The Claude Cookbook guide "Retrieval augmented generation" (published July 2, 2024) reached an end-to-end accuracy of 0.81, or 81%, on 100 questions with its Level 3 pipeline. Level 3 combines summary indexing with re-ranking by Claude. The basic RAG pipeline scored 71%, so the improvements added 10 percentage points.

Treat 81% as the result of one recorded run. That run used Claude 3 Haiku to generate answers and Claude 3.5 Sonnet as the judge that graded them, with the Claude Documentation as the knowledge base. Expect different absolute values when you re-run the notebook on current models.